Running `/clear` in Claude Code erases the context, Claude's working memory, and the next stretch of work begins without any recollection of the last session. Some knowledge should outlast that reset, such as a project's commands, important notes or architecture. Left unrecorded, it has to be rediscovered by Claude from scratch. The place to write down whatever Claude should remember from one session to the next is the CLAUDE.md file.